Jonas teaches high school physics and is writing a homework helper in Python. He has described his helper functions as tool definitions and wants the model to use them when needed and simply talk otherwise.

In the Anthropic Python SDK, a single Messages API request covers both cases. The `tools` parameter carries the list of tool definitions, each with a name, description and input schema, and `tool_choice={"type": "auto"}` lets Claude decide whether to call any of them:

```python
from anthropic import Anthropic

client = Anthropic()
MODEL_NAME = "claude-haiku-5-5"

response = client.messages.create(
    model=MODEL_NAME,
    max_tokens=4096,
    tools=tools,
    tool_choice={"type": "auto"},
    messages=[{"role": "user", "content": query}],
)
```

Here `query` holds the student's question and the model is Claude Haiku 5.5. The `auto` setting is also the default behavior when working with tools. Jonas should still add a detailed prompt that explains when a tool is appropriate and when it isn't.